# Troubleshooting: Claude Tag is silent or can't see a tool

Claude Tag, which puts Claude in Slack channels for organizations on Team and Enterprise plans, has a recognizable healthy response. Mention Claude with a request such as `@Claude summarize what this channel decided this week and list any open questions`, and the answer arrives in a thread beneath your message, closing with a footer that carries the model's name and a **Configure** link. A channel that wasn't selected at launch needs `/invite @Claude` first. The symptoms below cover the cases where something else happens.

**A notice begins "Claude isn't on in this channel yet."** The Launch Claude Tag step of setup was never finished. Complete that step, which is the one that turns Claude Tag on.

**There is no reply of any kind.** The channel isn't covered. Open `claude.ai/admin-settings/claude-tag`, look under **Claude's access**, select the **Channels** tab, and confirm that the workspace is listed there.

**Claude lists what it can access, but a tool you connected is absent.** On the same admin page, open the **Claude's connectors** tab under **Claude's access**. What you do next depends on what you find:

- The tool isn't on the tab: connect it again.
- The tool is on the tab: open its page and check that it applies to the channel where you asked.

**Claude says "I can't reach…" in an older thread.** If the thread began before the tool was connected, Claude wasn't told about the new connector. Start a fresh thread and ask there.